Removing someone from the entire organization by mistake is the risk when you only meant to drop them from one Claude Platform workspace. It happens if the **Workspace** dropdown on the Members page of the Claude Console is left at **All**. Select the intended workspace in that dropdown first. Then use the three-dot **More actions** menu on the person's row, pick **Remove member**, and confirm with **Remove**.